Monitor is the last of four key features of the MuleSoft MCP server listed on the MuleSoft plugin page in the Claude marketplace, after Scan, Discover and Govern. According to the listing, Monitor tracks three things across every service: traffic, cost and performance. It presents them in a consolidated view. MCP in the server's name refers to the Model Context Protocol.